**A null `actor.id` means unknown `actor.groups`**

`actor.id` is the user identifier in an Inference hooks frame, and whenever it is null, `actor.groups` is null or left out as well. A connection test is one such request, and many requests from Claude Tag are others. The reverse does not hold: groups can also be null or absent when Anthropic can't look them up. An AI security server for Inference hooks (Claude Enterprise organizations only) should read this as "groups unknown".